At the close of a tuning effort on a Claude-powered subtitle timing checker, a developer wonders which figure should lead the write-up. The cases she studied each round improved a lot, and she is tempted to quote that gain.

Claude Platform's eval hill-climbing workflow, a loop of running a fixed eval, reading failures, changing the app and running again, has one headline: the test-score delta between the baseline (the starting version) and the winner. Both scores already exist from the per-round runs, so she only needs to compare them. Gains on the cases she read while iterating are supporting detail.

Had she run the loop with no train/test split, she would report the delta across the whole set instead and label it **directional**, since the cases being scored are the same ones she tuned against.